**Possibly a basic question, but I keep seeing dated strings like `agent-memory-2026-07-22` in Claude API discussions. What are they actually for?**

That string is a beta header. On Claude Platform, beta headers let you access experimental features and new model capabilities before they become part of the standard API.

This particular one is required for memory stores, the beta Claude Managed Agents feature that lets agents keep information across sessions. You send it on memory store calls on the Claude API, Claude Platform on AWS, and Claude Models on Google Cloud (Anthropic managed). A second example is `managed-agents-2026-04-01`, which Managed Agents session endpoints use, and which Amazon Bedrock uses for memory store requests. On the three non-Bedrock platforms, sending both on one memory store call returns a 400 error.